# Reference sheet: limits and accepted values in beta Messages API tool types

This sheet collects the constraints that Anthropic's Claude beta Messages API places on three tool-related types.

**`BetaToolUsesKeep`.** The object has two fields. Its `type` is `"tool_uses"`, and its `value` is a number with a minimum of 0, so a negative value falls outside the schema.

```json
{ "type": "tool_uses", "value": 0 }
```

**`BetaToolUseBlock`.** This general block for a tool call has `type: "tool_use"`, a string `id`, an `input` map and a `name`.

- `name` needs at least 1 character.
- `caller` is optional.
- `toolset_name` is optional or null. For a tool_use from a toolset member it names the toolset family, runs from 1 to 64 characters and matches `^[a-zA-Z0-9_-]+$`.

**`BetaComputerKeyInput`.** This is the input of the computer toolset's `key` action, whose block carries `name: "key"` and `toolset_name: "computer"`.

- `repeat` is optional, has a minimum of 1 and a maximum of 100, and defaults to 1.
- `text` holds one key or a combination. A "+" attaches modifiers to a key, which gives strings such as "alt+Tab", "ctrl+s" and "ctrl+shift+Escape".
- Key names are case-insensitive.
- Common names are supported: "Up", "Down", "Left" and "Right"; "Home", "End", "Page_Up" and "Page_Down"; "Delete" and "BackSpace"; and "Return", "Tab" and "Escape".

```json
{ "text": "ctrl+shift+Escape" }
```

The two numeric floors differ: `value` in `BetaToolUsesKeep` may be 0, while `repeat` starts at 1.